A revoked certificate authority (CA) on a Claude Enterprise MCP tunnel makes requests fail immediately on any install that still uses it. When the check after a token leak finds your CA revoked, it has to be replaced. The order matters if a connect token also leaked: deploy the new connect tokens first, and replace the revoked CA afterward.